Priya, a freelance developer, is reading through Anthropic's Small Business plugin for a client who owns a dental practice. She sees that an offer letter is produced as a Word file and wonders why it isn't handed straight to the e-signature service programmatically.

The DocuSign routing reference of the plugin's job-post-builder skill answers her. According to that reference, the DocuSign API accepts a document from only two places: a template already in the account, or a URL that the API can fetch without credentials. It does not accept file uploads.

The `[Role]-Offer-Letter.docx` file that the skill creates in Phase 5 therefore cannot be uploaded through the API. The skill's Phase 6 instead uses Claude in Chrome to upload the file through the DocuSign web interface, from the user's own logged-in session.